A logistics startup checks photos of pallets for visible damage. One customer deployment calls the Claude API directly, a second runs on Claude Platform on AWS, and a third on Claude Models on Google Cloud (Anthropic managed). The team is drafting a spreadsheet to track which models and interfaces can look at photos in each place.

For these three platforms, every cell would say yes. Vision, which is image input to Claude, is available for all models on each of them, both through the Messages API and through Claude Managed Agents.

The team can therefore run a single photo check with the Messages API or hand the inspection to an agent on any of the three. In the Messages API, the pallet photo is an `image` content block whose source is base64-encoded data, a URL, or a `file_id` from the Files API.